**Starting the application, and handling its token**

At a farm management software company, one engineer has AWS access and a colleague has the Anthropic login. They plan to paste the application link into a team-wide channel and finish after the weekend. Their goal is to let growers' cooperatives control the storage of retained Claude conversations on Amazon Bedrock.

The Enterprise Frontier Safeguards (EFS) platform application calls for doing both halves together. Once outbound identity federation is on, this command begins it:

```bash
aws bedrock start-trusted-access-program-account-application \
  --program-identifier anthropic-efs-platform \
  --region us-east-1
```

The response contains an `applicationToken`, which goes into this link to the Verification Portal:

```text
https://portal.anthropic.com/partner-login/aws#applicationToken=<application token>
```

The link has to be opened within an hour and treated as a secret, which rules out both the delay and the shared channel.